Building DCF (discounted cash flow), LBO (leveraged buyout), 3-statement or comps models live in Excel is handled by the Model Builder. Turning an earnings call plus filings into a model update and a draft note falls to the Earnings Reviewer. Taking a sector or theme to an industry overview, competitive landscape, peer comps and ideas shortlist is the Market Researcher's task. Anthropic groups the three under "Research & modeling" in Claude for Financial Services, the `anthropics/financial-services` repository.